**Q: Rules change over time. Where does the fraud-detection skill in `anthropics/healthcare` keep the public rule data it cites, and how is it versioned?**

Anthropic's skill versions its reference data by date-of-service quarter. The data covers NCCI/MUE, LEIE, PFS and enrollment, the public rulebook that the skill screens Medicare and Medicaid claims against. `scripts/reference-data.js` loads it from `$CLAUDE_HEALTHCARE_DATA/fraud-detection/data-cache/reference/`, where `$CLAUDE_HEALTHCARE_DATA` is the plugin's data parent directory, `~/.claude/data/healthcare` by default. `scripts/fetch-reference.js` fetches it and takes the quarter as an argument:

```bash
node "${CLAUDE_PLUGIN_ROOT}/skills/fraud-detection/scripts/fetch-reference.js" 2026q3
```

The fetch is needed on a first run or for a new quarter, and is skipped when the data is already present.